**The five-minute limit on silent API streams in Claude Code**

Five minutes without any data became the cutoff for an API stream in Claude Code as of April 13, 2026. Once that much time passed in silence, the stream was aborted and a non-streaming retry followed, so the session did not hang indefinitely. This change to stalled stream handling shipped in version 2.1.105.